A developer building a tutoring tool already has a working `client.messages.create()` call in the Anthropic Python SDK. He wants the answer to appear for students gradually, without rewriting his request.

Streaming from the Claude Messages API needs only two changes. He calls `client.messages.stream()` inside a `with` block, passing the arguments he already gave `create()`, and then loops over `stream.text_stream`, which yields the reply a few words at a time. The client made by `anthropic.Anthropic()` takes the API key from the `ANTHROPIC_API_KEY` environment variable.

```python
import anthropic

client = anthropic.Anthropic()
question = (
    "Explain what a load balancer does, "
    "in three short paragraphs."
)

with client.messages.stream(
    model="claude-opus-5-5",
    max_tokens=1024,
    messages=[{"role": "user", "content": question}],
) as stream:
    for text in stream.text_stream:
        print(text, end="", flush=True)
```

On every pass through the loop, `text` holds the next few words from Claude Opus 5.5.